Idris facilitates a Model Context Protocol (MCP) Interest Group and has two problems in one week: participants disagree about a technical approach, and another group claims a topic that his group has been discussing.

SEP-2149 (MCP Group Governance and Charter Template, Final, created 2025-01-15) routes these differently. Technical and design disagreements within a group's scope should be resolved locally first. Working Groups use lazy consensus, then a vote, then escalation. In Interest Groups, the Facilitator tries to find rough consensus before escalating.

Five kinds of disagreement should go directly to Core Maintainers: scope disputes (whether a topic falls within the charter), authority disputes (whether the group may decide the matter), cross-group conflicts, code of conduct or behavioral concerns, and membership or participation disputes.

Idris works the technical question through discussion and takes the clash with the other group straight to the Core Maintainers.